`bin/enable-multiagent.sh` is the script that turns on multiagent mode in Deal Desk, Anthropic's Claude Managed Agents workshop app. It adds the roster of sub-agents as a new version of the agent. Because Deal Desk always creates sessions with `ids.agent`, which refers to the latest version, new sessions pick up the roster automatically. The app's design has a coordinator agent delegating to four research sub-agents in parallel.

```bash
bin/enable-multiagent.sh
```